**Seeing owned and shared artifacts in one listing**

To view both the hosted artifact pages a user owns and the ones other people shared with them, a listing must be scoped to `"all"`. Narrowing it to pages received from others takes `"shared"`, and an unscoped listing shows only the user's own pages, because the default is `"mine"`. These values belong to the `scope` field of the TypeScript Agent SDK's `Artifact` tool, used with `action: "list"`. Apart from `scope`, the list action permits just one other field, `limit`. The tool must be available first, since Agent SDK sessions leave it off by default.

```json
{ "action": "list", "scope": "all", "limit": 10 }
```